A person who has a dashboard in Claude and wants to continue developing it in Perplexity can use a plugin made for that handoff. It passes the Claude dashboard to Perplexity Computer, where further building takes place. In the Claude marketplace, this plugin appears under the name Perplexity Computer, with an "Add to Claude" link on its page.